Version 2 (v2) of the code execution tool launched in beta on the Claude API on September 2, 2025. It replaced the original code execution tool, which could run only Python. In v2, Claude can execute Bash commands and manipulate files directly, and these capabilities include writing code in languages other than Python.